**My understanding is that analytics in the La Growth Machine extension for Claude run by default and I have to switch them off myself. Correct?**

Yes, that's correct: La Growth Machine describes the extension's usage analytics as opt-out. Unless you act, each tool call sends an event with the event name and tool name to La Growth Machine's API. There are two ways to stop it. You can enable the toggle labeled "Disable usage analytics", or you can set this instead:

```
LGM_DISABLE_TELEMETRY=true
```

Either one stops all analytics requests, according to La Growth Machine's marketplace listing, so you do not need both.